Forty modules in an old analytics codebase need reviewing, and Diego has been working through them with Claude one after another. The modules barely depend on each other, so the single-file queue feels wasteful. He wonders whether several pieces could move forward at the same time.

The technique he is looking for uses subagents. A big task can be split across subagents, each taking a part of the work, and they work in parallel rather than in sequence. Diego's review is a large job that divides into separate pieces, which is the shape that splitting calls for. Claude Academy teaches this in its "Build with Claude" collection, which covers Claude Code, the Claude API, and agents. He can visit https://academy.claude.com/collections/build-with-claude and pick the material on splitting a big task across subagents.